Last spring's puzzle still bothered Wen, a product manager: why would a Slack assistant stay quiet when several messages, taken together, clearly pointed to work that needed doing?

For Claude Tag, Anthropic's product for adding Claude to a Slack channel, the explanation lies in how it used to decide. Before the update of August 13, 2026, a lightweight classifier determined when Claude should act. It looked at each new message on its own and made one yes-or-no call. Claude saw one message at a time, so its choice to act proactively rested on what was in front of it and not on the wider context of the channel. A need that only appeared across several messages was invisible to that method.

The update removed the classifier. Claude now uses context from across the channel when it decides whether to contribute.